**I've been estimating my Claude API cost per request from the word count of my prompt. Good enough?**

No. Read the exact counts instead. Every response from the Messages API includes a `usage` block that holds the token counts you're billed for:

```json
"usage": {
  "input_tokens": 780,
  "output_tokens": 41
}
```

A call's cost is its input tokens times the model's input rate, plus its output tokens times the model's output rate. Both rates are given per million tokens on Claude's pricing page. Read `usage` for each model separately, because the same text can come to a different number of tokens on different models: Claude Sonnet 5 and Claude Opus 5 use a newer tokenizer that produces approximately 30% more tokens for the same text, while Claude Haiku 4.5 uses the previous one.